**`TelemetryDestinationDeliveryHealth` and `TelemetryDestinationSignalDeliveryHealth` (Claude API)**

`TelemetryDestinationDeliveryHealth` is an object that holds the most recent delivery results the Claude API records for a telemetry destination, which is an OpenTelemetry destination registered for an organization. `TelemetryDestinationSignalDeliveryHealth` is a related object with a narrower scope: it holds the most recent delivery results for one signal of the destination. The same caution applies to both objects, namely that their values can lag behind the latest deliveries.